Members of a running club use a small training-log app that also works as a connector for Claude. The developer is tired of handling password resets and would like people to get in with the Claude account they already have.

Signing in with Claude covers this. It launched in beta on December 16, 2026, and it lets a developer's users sign up or sign in with their Claude account from a connector, an app, or a website.

As of that date, no access request was needed to start. The developer works in three steps:

1. Create an app for signing in with Claude in the Claude Console.
2. Test it with up to 10 test users, such as a few club volunteers.
3. Publish the app for review.

An eleventh tester would exceed the test limit of 10.